A user who is new to Markifact's Google Ads plugin for Claude, or who wants guidance on its workflow, has a skill meant for that situation. It covers discovering and running marketing operations with the Markifact plugin, choosing connections and accounts, and working with files. Within the Google Ads by Markifact plugin, this onboarding skill is named `getting-started`.